A developer at a research firm is writing an internal guide for colleagues who look into individual bets and the accounts behind them. He needs the exact names of the tools that they will meet when they use Claude for this work.

The Polywhaler plugin for Claude, which covers large trades on Polymarket and Kalshi, includes ten tools in this area. Three have trades in their names: get_trade, list_trades and list_wallet_trades. Three more concern wallets: get_wallet, get_wallet_positions and get_wallet_score_history. Two concern clusters, the groups of wallets that appear to be one trader: get_wallet_clusters and list_clusters. The last two are list_aggregated_positions and add_to_watchlist.

His guide should note two conditions. Apart from the watchlist, every tool is read only, and Claude follows or unfollows wallets only if the user allows it when connecting. Each tool call counts as one request against the Polywhaler account's daily API quota.